**If I fork a conversation into two branches, or hand it to another user's session, will the thinking blocks be rejected? I assumed the API diffs against my previous call.**

It doesn't use your previous request at all. On Claude models with preserved thinking, such as Claude Opus 5.6, the prefix check tests each thinking block against its own record. The API takes what comes before the block in the current request and compares it with what the block's `signature` recorded when Claude produced it.

Sessions, IDs, and users aren't considered, only content: `system`, `tools`, and earlier messages. Identical content passes in a new request or a fork, so both branches can carry the same thinking as long as what precedes it stays unchanged.